**`ANTHROPIC_API_KEY` and provider variables when Claude is unresponsive in GitLab**

`ANTHROPIC_API_KEY` is the CI/CD variable that a Claude Code job in GitLab CI/CD (beta) uses to reach the Claude API. Jobs that use Amazon Bedrock or Google Cloud's Agent Platform depend on cloud provider variables instead. When the variables for your provider are missing, Claude may not respond to `@claude` commands. Make sure they are present. The API key is added under **Settings** → **CI/CD** → **Variables** as a masked variable, protected as needed, and is never committed to the repository.